**At what point does the identity token get exchanged?**

*Curious about timing in Claude Workload Identity Federation. Is it at client construction? And is the JWT read just once?*

With the Anthropic SDK or the `ant` CLI, the exchange happens on the first request, and your workload writes no exchange code. The JWT isn't read only once either. Ahead of the access token's expiry, the client reads the identity token again and performs a fresh exchange.

Plain curl has no such helper. A curl workload makes the standard token exchange call that any federated workload uses, trading its JWT for a short-lived bearer token with the `org:admin` scope granted by its rule. It then puts that token in the `authorization: Bearer` header of its Admin API requests.